An IT administrator has just taken over a Claude organization that has the HIPAA configuration enabled. A departing colleague says one of the owners agreed to the terms for using artifacts, but nobody remembers which edition of the text it was.

The Compliance API activity feed in the Claude API keeps this as `org_hipaa_artifacts_terms_accepted`. The activity records that an owner of the organization accepted the terms for using artifacts with the HIPAA configuration enabled.

```http
GET /v1/compliance/activities?activity_types[]=org_hipaa_artifacts_terms_accepted
```

Two string fields identify what was accepted. `terms_version_label` is the version label of the terms, for example "2026-10-02". `terms_content_hash` is the SHA-256 digest of the accepted terms, written in hex. The administrator copies both values into the handover notes, along with the activity's `actor` and, when present, its optional `created_at`.